Two checks tell a developer whether a Claude workload on Google Cloud's Agent Platform falls within coverage. Does the setup guide from the Anthropic account team list both the endpoint and the model? An endpoint or model absent from the guide is not covered. Is the workload batch prediction? If so, it is not covered either. These limits belong to Enterprise Frontier Safeguards (EFS), which is in beta on this platform.